To terminate inner TLS, the proxy in an MCP tunnel (a Claude Platform research preview) needs a certificate signed by a certificate authority that the developer controls. The quickstart has OpenSSL generate both pieces with RSA 2048. The longer-lived one lasts 3650 days: it is the authority, subject `/CN=mcp-tunnel-ca`, saved as `data/ca.crt` beside its key `data/ca.key`. The shorter-lived one lasts 90 days and is what the proxy uses, saved as `data/tls.crt` beside its key `data/tls.key`.